A cloud admin at an online language school gets a ticket from the team behind its Claude-based tutoring app: "We've accepted Anthropic's terms, please provision storage." Before creating anything, he wants to know whether the storage is needed at all.

The answer depends on which offering the school uses. On Claude Platform, one set of terms covers Enterprise Frontier Safeguards (EFS, in beta) and Enterprise Data Controls, but the next steps differ once access is granted:

- **EFS:** the company moves on to adding cloud resources.
- **Only Enterprise Data Controls:** the company doesn't need its own storage bucket.

The admin first checks that the Claude Console's Programs page shows **Configure**, which confirms access. He then asks the team which case applies. If the school uses Enterprise Data Controls alone, he can close the ticket without creating a bucket.